# Worked example: debugging a TypeScript Agent SDK app that sends images

A developer builds a tool that streams messages with product photos to Claude through an async generator passed to `query()`. A Cancel button calls `abort()` on the `AbortController` given as the `abortController` option.

**First problem.** The `for await` loop throws an `AbortError`:

```text
Claude Code process aborted by user
```

This message and `Operation aborted` both mean the query was aborted, and two causes are worth checking: the app's own `abort()` call, or an exception in the generator. The developer confirms that nothing called `abort()`. The `AbortError` never includes the generator's error message, so the developer surfaces it. `buildMessage` is the app's own helper.

```typescript
async function* messages(paths: string[]) {
  try {
    for (const path of paths) {
      yield await buildMessage(path);
    }
  } catch (error) {
    console.error("generator failed", error);
    throw error;
  }
}
```

The log shows a mistyped photo path, which the developer corrects.

**Second problem.** The loop now runs without errors, but the answer ignores the photo. The helper had built an image block with no `source` object. The Agent SDK passes no error to application code in that case. Claude received the text `[Image could not be processed: image block has no source object]` where the image should have been, and replied without it. Giving each image block a `source` object fixes this.

**If an undocumented error had appeared,** the next step would be to search the open issues in the anthropics/claude-agent-sdk-typescript GitHub repository, or to file one with the complete error text and SDK version. Python reports go to anthropics/claude-agent-sdk-python.